A developer building an internal network dashboard for a shipping broker tries to fetch Claude's permitted addresses with raw HTTP and sees "not found". He suspects a mistyped URL.

A 404 from Claude Platform's IP allowlist Admin API often has other causes. The beta header `anthropic-beta: admin-ip-allowlist-2026-10-22` may be absent, the access token may lack the `org:admin` scope, or the credential may not suit the organization type. Individual Claude Console accounts get 404 too.

Neighboring statuses point elsewhere. A 401 means the credential is absent, invalid, scoped to a workspace, or created for a parent organization instead of within one of its organizations. A 403 with no error code means the Enterprise Admin API key is missing the scope, or the linked account's role can't manage the allowlist. Organizations that a cloud platform manages receive 403 or 404, since the endpoints aren't available there.